**`allowed_tools` with `Read`, `Grep`, and `Glob` for skills in the Claude Agent SDK**

Setting `allowed_tools` (Python) or `allowedTools` (TypeScript) to `Read`, `Grep`, and `Glob` lets Claude inspect files during a skill without stopping for approval. The setting sources load skills from the filesystem, and `"all"` lets Claude invoke every discovered skill. If an organization sets `allowManagedPermissionRulesOnly` in managed settings, Claude Code ignores the tool list.

```python
options = ClaudeAgentOptions(
    setting_sources=["user", "project"],
    skills="all",
    allowed_tools=["Read", "Grep", "Glob"],
)
```

```typescript
const options = {
  settingSources: ["user", "project"],
  skills: "all",
  allowedTools: ["Read", "Grep", "Glob"]
};
```